The resumption token of Resumable Messages, a Claude API feature in beta, is what continues a paused web search turn when the request enables that feature. After a response with `stop_reason: "pause_turn"`, the continuation uses that response's token. If the continuation enables Resumable Messages and omits the token, it can return a 400 error. A turn resumed with a token also applies the web search tool's `max_uses` limit to each request, not to the whole turn.